The cold-start-interview skill of the regulatory-legal plugin (anthropics/claude-for-legal) uses two separate terms for connectors. One that is listed in `.mcp.json` is merely "available." One that is actually responding is "connected." The skill warns that confusing the two destroys trust. It therefore tells Claude to test a connector where possible by calling a simple MCP tool, such as a list or search, and to report ✓ only on a successful response, never on configuration alone.